The Zoom Scribe batch pipeline, as the scribe skill of the partner-built Zoom plugin for Claude describes it, has five steps. A client submits a batch job and receives a `job_id` that identifies it. The client then either polls `/jobs` or waits for a webhook, inspects `/jobs/{jobId}/files`, and finally ingests the transcript outputs. The skill writes the flow this way:

```text
submit batch job
  -> receive job_id
  -> poll /jobs or wait for webhook
  -> inspect /jobs/{jobId}/files
  -> ingest transcript outputs
```